Radio producers at a community station use a Java tool that drafts show notes with Claude. Its timing dashboard lists "prepare show notes" as one entry, and the developer wants the Claude work to appear underneath that entry, in the same timeline.

OpenTelemetry tracing in the Anthropic Java SDK gives this shape when the SDK call is made while one of the application's own spans is current. A span is the record of one operation in a trace. Three levels result: the application's span contains the SDK span, and the SDK span contains the Claude API span.

```java
Span span = tracer.spanBuilder("prepare_show_notes").startSpan();
try (Scope scope = span.makeCurrent()) {
    var message = client.messages().create(params);
} finally {
    span.end();
}
```

Here `tracer` is the application's OpenTelemetry tracer, `client` is the Anthropic client, and `params` holds the request. In the trace, `prepare_show_notes` is outermost and the API span is innermost.